`/draft-content` is the command in Anthropic's Marketing plugin that drafts blog posts, social media, email newsletters, landing pages, press releases and case studies. The plugin's README gives this example input:

```
> /draft-content
Type: blog post
Topic: How AI is transforming B2B marketing
Audience: Marketing directors at mid-market SaaS companies
Key messages: AI saves time on repetitive tasks, improves personalization, requires human oversight
Tone: Authoritative but approachable
Length: 1200 words
```

According to the README, the resulting draft has an engaging headline, an introduction with a hook, organized sections, SEO-optimized subheadings and a clear call to action.